To verify which AI agent is which at the minimum viable level of security, an organization gives every agent instance a persistent ID that is backed by cryptographic material rather than being only a label, follows the agent's lifecycle from creation to retirement, and includes the ID in all logs and access requests. Anthropic lists this capability, unique cryptographic identifiers, as the Foundation tier of agent identity verification in "Zero Trust for AI Agents."